A user working with Claude might ask to import a .env file, or to mount one. Other requests could be to list Environments or create a new one, to view the secrets in an Environment or add to them, or to store an API key or token. Here an Environment means a 1Password Developer Environment. All of these requests are named in the usage description of `1password-environments`, the secret-managing component of the 1Password Developer Tools plugin.